**`CLAUDE_CODE_YOU_SHOULD_KNOW_DEBUG`**

Set to `1`, the environment variable `CLAUDE_CODE_YOU_SHOULD_KNOW_DEBUG` makes Claude Code display debugging lines for the You should know mod. One line appears above the prompt for each of the last three checks the mod made in the current session. Its purpose is to confirm that the mod is checking when no notes appear.

```bash
export CLAUDE_CODE_YOU_SHOULD_KNOW_DEBUG="1"
claude
```

Claude Code v2.1.287 or later is required.